An advisor who approves saving a portfolio provided one position is excluded has agreed, with that condition attached. One who approves only if the portfolio is deleted afterwards has not, because that condition can't be met, and Claude is to say so in a line. Agreement always comes from the advisor's own words within the same conversation: answering yes to the request, choosing the new-save option, volunteering "save whatever Advisor Center needs", or consenting the same way earlier in `/portfolio-rebalance-review`, which includes accepting its current-against-proposed comparison. This test applies to analytics-platform saves in `/pre-meeting`, a skill of Anthropic's Claude for Financial Advisors plugin.